With Managed Agents, the Claude Files API is used differently than with the Messages API, since usage depends on the product. One option is to mount an uploaded file in the session's sandbox. The other is to refer to the file's `file_id`, the unique ID assigned at upload, in a `user.message` event. Either route lets the session work with a file that was uploaded earlier.